Suppose a Python Agent SDK app wants to display the files that a tool on an external MCP server handed back as `resource_link` blocks. In the tool result, Claude gets every link as one line of text, but the app should leave that text unparsed. A structured list of dicts describing the links is available from Python SDK 0.2.150 and Claude Code v2.1.257 onward, under the `resourceLinks` key of the `tool_use_result` dict on the `UserMessage`.

```python
def returned_files(message):
    return (message.tool_use_result or {}).get("resourceLinks", [])
```